Two-step verification by text message for Claude can be turned on only in a web browser:

1. Sign in at claude.ai.
2. Click the profile icon in the bottom-left corner and go to Settings > Account.
3. In the Two-step verification section, click "Set up" beside Text message codes.
4. Enter a phone number and click "Text me a code."
5. Enter the six-digit code and click "Confirm."

A message beginning "Two-step verification is on" confirms the setup. It works on Free, Pro, Max, Ultra, and Team plans, outside Enterprise-plan organizations and those requiring single sign-on (SSO). Pick a number you expect to keep, since Support can't turn it off.